The Zoom Meeting SDK and RTMS are the two meeting-specific subscription types in the Zoom plugin's guide "Retrieve Meeting Details and Subscribe to Events". The Meeting SDK provides events only for the meeting that was joined. RTMS, which the guide uses for real-time media events, provides only the events and media of a specific meeting. The guide, from a partner-built Claude plugin, contrasts both with account-level webhooks, WebSockets and the Reports API.